An operations engineer wants her weekly email to managers to say, in plain words, what each employee is still waiting for as Claude Desktop moves from a cloud provider to Claude Enterprise. She needs to know which labels her script will meet so she can translate them.

The labels come from `history-import-status.json`, the status file that Claude Desktop 4.16336.0 and later write for each user. Two fields in each entry hold Claude's migration step names: `pending`, which lists steps that haven't run yet for an `in_progress` entry, and `gaps`, which lists steps that found something and couldn't migrate all of it.

Both draw on the same names, such as `sessions`, `projects`, `scheduledTasks`, `memory`, `skills`, `plugins` and `extensions`. These are examples and not a closed set, since `marketplaces` can appear in `pending` too, so her script should pass through any name it doesn't recognize.